A backend developer starts a long database migration in one terminal and keeps working on an API in another. Every few minutes she switches windows to see whether the migration has finished, and it breaks her concentration.

Claude Code's cross-session messaging, which lets Claude pass text between your Claude Code sessions, includes an idle notice that removes this checking. Claude in her API session can ask the migration session to send back a single notice the next time it goes idle or exits. A session counts as idle once it has finished a turn and has nothing queued. The notice works only between sessions on the same machine, and both the asking session and the watched session must run Claude Code v2.1.236 or later. It is designed for waiting on a long task in another session, so she can stay in the API terminal until the notice arrives.